Thomson Reuters' pilot of Claude Cowork, run with Claude Enterprise across teams that don't typically build software, included skeptics. Anthropic's guide "Deploying Claude across your organization" reports what changed their minds: "The skeptics converted not after a demo but after a couple hours of running real workflows."